A freelancer building a booking site for yoga studios wants members to log in with their Claude accounts. He starts writing the Python redirect handler and stalls at the first constant, because he has nothing that identifies his site to Claude.

The missing value is the client ID, and Sign in with Claude (a beta service) expects him to obtain it before the coding begins. He sets up a sign-in app by registering his OAuth app, then copies the client ID from platform.claude.com into his code:

```python
AUTH = "https://auth.claude.com"
# Copy from platform.claude.com after you register your OAuth app.
CLIENT_ID = "clid_01ABcDeFgHiJkLmNoPqRsTuV"
REDIRECT_URI = "https://app.example.com/claude/callback"
```

The ID shown illustrates the format, and his own value replaces it. The back end later sends it as the `client_id` parameter in the query string of the authorization URL.